**Reference Sheet: How a dd-checklist Checklist Varies by Target**

The dd-checklist skill, from the private-equity plugin in Anthropic's anthropics/financial-services repository, has Claude adjust a due diligence checklist to the target company through conditional workstreams and sector additions.

**Workstreams without a condition.** Financial, Commercial, Legal, Operational and HR / People are listed with no qualifier. HR / People, for instance, has six items: org chart and headcount trends, compensation benchmarking, benefits and pension obligations, key employee retention risk, culture assessment, and union/labor agreements.

**Workstreams with a condition.** Two of the seven depend on the target. IT / Technology is for tech-enabled businesses. Environmental / ESG is used where applicable and has three items: environmental liabilities, regulatory compliance history, and ESG risks and opportunities.

**Sector additions.** Claude is told to add relevant items automatically, based on sector.

| Sector | Items added |
|---|---|
| Software/SaaS | ARR (annual recurring revenue) quality, cohort analysis, hosting costs, SOC2 |
| Healthcare | Regulatory approvals, reimbursement risk, payor mix |
| Industrial | Equipment condition, environmental remediation, safety record |
| Financial services | Regulatory capital, compliance history, credit quality |
| Consumer | Brand health, channel mix, seasonality, inventory management |

Consumer and Software/SaaS each add four items, and the other three sectors add three each. For an industrial target, environmental remediation arrives as a sector addition, and it is separate from the environmental liabilities item in the Environmental / ESG workstream.